**Q: I prefilled `{` on Claude Haiku 4.5 and the response begins with `"athletes":[`, which isn't valid JSON. Where did my brace go?**

Your brace stayed in the request. With assistant-message prefill, Claude Haiku 4.5 continues from the partial assistant message you supplied, so the returned text leaves out the `{` that you wrote. Put it back before parsing. With the reply text stored in `message`, the Python is:

```python
output_json = json.loads("{" + message[: message.rfind("}") + 1])
```

This prepends the opening brace and cuts the string after the last `}`. Bear in mind that the pattern is tied to the legacy Claude Haiku 4.5. Current models (Claude Opus 5.5, Claude Sonnet 5.5, Claude Fable 5.1, Claude Haiku 5.5) return a 400 for any request ending in an assistant message.